**Q: I'm writing one shared request helper for all the Claude Compliance API endpoints. What should it do about API versioning?**

Have it attach the `anthropic-version` header to every request, with no per-endpoint exceptions. The value must be an available API version, for example `2026-10-21`:

```bash
curl --fail-with-body -sS \
  "https://api.anthropic.com/v1/compliance/activities?limit=1" \
  -H "x-api-key: $ANTHROPIC_COMPLIANCE_ACCESS_KEY" \
  -H "anthropic-version: 2026-10-21"
```

This call returns your organization's most recent activity event, using any key with the `read:compliance_activities` scope.

Sending the header every time is what lets identical code work across all `/v1/compliance/*` endpoints. Without it, behavior splits: some endpoints reject the request with a 400 `invalid_request_error`, and the rest process it as version `2023-06-01`.